**I've searched the Anthropic Rust crate for `run_custom_tool` and can't find an import for it. Was it renamed?**

There is nothing to import, because `run_custom_tool` is your own function. In the Rust loop that streams Claude Managed Agents session events over SSE (server-sent events), you write it yourself. It takes two inputs: the tool's name and the tool's input, the latter as a `serde_json::Value`. The loop calls it and sends the output back to the session as a custom tool result:

```rust
let output: String = run_custom_tool(name, input);
send(UserEvent::user_custom_tool_result(id, output))
```

Here `UserEvent` is an alias for `BetaManagedAgentsEventParams`, `id` identifies the tool call, and `send` is a small closure that posts an event to the session through the beta `client.beta().sessions().events()` API.